**In Claude Code, what's the difference between denying `Bash` and denying `Bash(rm *)`?**

One removes the tool and the other filters its use. A deny rule with a bare tool name like `Bash` takes the tool out of Claude's context entirely, so Claude never sees it. If you add that rule partway through a session, Claude can't call the tool from its next tool call on. A scoped deny rule like `Bash(rm *)` leaves Bash available and blocks matching calls at the moment Claude attempts them. Choose the bare name when Claude shouldn't have the tool, and the scoped form when only certain calls should be stopped. Bare-name removal works for every tool except `EndConversation`.